When the body of a request takes too long to reach the Claude API and has not fully arrived in time, the API does nothing with it and responds with HTTP 400. Reducing the size of the body, or using a faster connection, is the advised response. The beta reference labels this case `request_body_timeout` and types its details as `BetaRequestBodyTimeoutErrorDetails`.